Coinversa Pulse is a Claude marketplace plugin whose Hyperliquid data falls into several categories. Its listing names live positions, liquidations, open interest, funding and order-book depth. It also names full trading history with PnL (profit and loss), as well as HIP-4 prediction and outcome markets. The plugin delivers these as market data and analytics only, not as investment advice.